**Anthropic Ruby SDK 2.11.0**

Anthropic Ruby SDK 2.11.0, released 2026-11-19, made two additions to the Admin API. Claude Code managed settings became part of it, and its plugin methods gained the `sandbox_egress_restricted` error. An error of the same name had been added to Admin API write methods earlier, in version 2.7.0 on 2026-11-09.